**`return {"error": "..."}` in an MCP tool**

`return {"error": "..."}` is an incomplete way to report a failure in version 2 of the MCP (Model Context Protocol) Python SDK. The error message does get sent to Claude, but `isError`, the result field that is true when a tool failed, is not set to true. The failure therefore looks like a successful answer. Raising `ToolError` sends the same message and also sets the field.

```python
return {"error": "..."}   # isError is not set to true
raise ToolError("...")    # isError is set to true
```